To define a coding assistant in Claude Managed Agents, a TypeScript program supplies four things: a name, a model, a system prompt and a list of tools. These settings are stored on the agent, a persisted and versioned configuration object that must exist before any session starts. The example below uses the model `claude-opus-5-6` and a toolset entry of type `agent_toolset_20260401`, and the beta SDK method that stores them is `client.beta.agents.create()`.

```ts
const agent = await client.beta.agents.create({
  name: "Coding Assistant",
  model: "claude-opus-5-6",
  system: "You are a helpful coding agent.",
  tools: [
    {
      type: "agent_toolset_20260401",
      default_config: { permission_policy: { type: "auto" } },
      configs: [
        { name: "web_fetch", enabled: false },
        { name: "web_search", enabled: false },
      ],
    },
  ],
});
```